**Worried about shadow AI at my company. Any advice from Cyera's Claude rollout?**

Joe Tustin, Cyera's Principal Technologist for Applied AI, addressed this directly in an interview with Anthropic about Cyera's use of Claude. His recommendation for anyone worried about shadow AI is to create a sandbox environment to test in. He also questioned the idea that it is a bad sign. "I don't think shadow AI is a bad metric," Tustin said. In his view it shows that a company has innovative employees who see the possibilities in front of them.